Your learning, the Claude Academy page that lists a learner's courses and badges, shows a banner when some courses count somewhere other than the learner's organization. The banner gives the number and offers to move them. A confirmation then lists each course so the learner can pick, and nothing moves before they confirm. Afterward, people able to view the organization's reports see the moved courses with progress and dates, but never quiz scores. Courses can't be moved between Claude accounts with different email addresses.